**Protecting held-out cases without dropping their transcripts**

It may seem safest to skip writing test-case transcripts when hill-climbing a Claude-powered app, so that nothing held-out can influence a proposed change. That would deprive the report and the before/after pairs of data they depend on. The safeguard sits elsewhere, in giving the Analyze step the train files only. The eval run saves a transcript for train and test cases alike, under the path `vN/traces/<id>_rep<k>.json`.